**Is a freshly created Claude Tag Bundle Domain locked? And why are its two timestamps identical?**

In the example response for the Claude API's beta Create Bundle Domain endpoint, the new network rule is not locked, since `read_only` is `false`. That field is true only when this API cannot update or delete the Bundle Domain.

```json
{
  "created_at": "2026-12-01T17:00:00Z",
  "read_only": false,
  "updated_at": "2026-12-01T17:00:00Z"
}
```

Both timestamps are date-time strings. `created_at` is the time the Bundle Domain was created, and `updated_at` is the time of its last change. In the example, which shows a rule just returned from a create call, both hold `2026-12-01T17:00:00Z`, so matching values are what that response shows rather than a sign of a problem.